A startup is building a research agent for equity analysts. Analysts distrust summaries that rest on secondhand commentary, and they want claims about a company's earnings traced to what the company filed. The team has been debating whether to write its own scraper for regulatory filings.

Claude's web search tool is worth testing first. Since May 18, 2026, the web search tool returns richer SEC filing data. That makes it easier to ground answers in primary sources, with citations an analyst can follow.

The improvement is aimed at financial research agents, earnings analysis, and due-diligence workflows, which covers this product. The startup can give its agent the web search tool, run typical analyst questions through it, and check the cited SEC filings before committing engineering time to a scraper.